**TTL-scoped webhook subscriptions (MCP Events extension)**

A webhook subscription in SEP-3415, the Model Context Protocol Events extension (created 2026-10-05, Final), is scoped by a TTL, or time to live. The client suggests a lifetime and the server grants one. If the client stops refreshing before the granted expiry, the subscription expires. The TTL acts as the server's resource-control knob. Short grants let subscriptions live as in-memory soft state that expiry cleans up, whereas long or no-expiry grants move the durability and cleanup burden onto the server.